**Where does extended thinking go in a hillclimb v2 transcript? I've been pasting it at the top of `content`, and it clutters everything.**

It has a dedicated field. A `Turn`, meaning one entry of a rep's transcript in the hillclimb state schema (v2), accepts an optional `thinking` string for the assistant's extended thinking, and `report.html` shows that text as collapsible. That leaves `content` for the reply itself.

The other optional string on a `Turn` is `name`, which holds the tool name on `tool_call` and `tool_result` turns.

```json
[
  { "role": "assistant", "thinking": "I need the stock level first.", "content": "Checking inventory." },
  { "role": "tool_call", "name": "check_stock", "content": "{\n  \"sku\": \"A12\"\n}" }
]
```